# Timeline of a first run: ip-legal cold-start-interview

This sequence follows the instructions that the cold-start-interview skill gives Claude on a fresh install of the `ip-legal` plugin, from Anthropic's repository anthropics/claude-for-legal. The skill interviews a lawyer about their IP practice and writes their practice profile, and its description names it as the only skill that should run on a fresh install.

**First, the state check.** Claude reads the profile file, a CLAUDE.md in the plugin's config folder. A missing file starts the interview. A `<!-- SETUP PAUSED AT: -->` comment leads to an offer to resume from that section. Leftover `[PLACEHOLDER]` or `[Your Company Name]` markers with no pause comment lead to a choice between starting fresh and resuming where the placeholders begin. A fully populated file means setup is skipped unless `--redo` was passed.

**Next, the interview and the document request.** Claude asks for the portfolio list or IP management export, brand guidelines, cease-and-desist templates, the enforcement playbook and the open source (OSS) policy. The lawyer can supply file paths, Google Drive links or IP-management record IDs.

**Then, the reading.** From those documents Claude extracts actual positions on enforcement thresholds, the approval chain, brand watch settings and OSS rules, and records where the lawyer's description departs from what the templates and playbooks require.

**Last, once the profile is written, the wrap-up.** Claude shows a summary and asks, "What did I get wrong?" It offers a test, such as running a proposed mark through clearance or looking at what is coming up on the portfolio register. If an IP management system is connected, it also offers to bulk-load the register and surface upcoming renewals.